Game designers at a small studio pull build status from an in-house server through Claude. Their tools programmer wants two separate places that record newly trusted certificates, so that one can confirm the other.

An MCP tunnel in Claude Enterprise offers two records of an added certificate authority (CA), the certificate that Anthropic checks the studio's proxy against. The first is the tunnel's page in **Organization settings > Tunnels**, at `https://claude.ai/admin-settings/tunnels`. The second is the Compliance API, which shows the addition only if that API is turned on.

The two share a delivery path, however: both reach the studio through Anthropic's content delivery network (CDN). Anthropic also sends no email about a CA change. The programmer should print the CA fingerprint of each tunnel install after setup and on a schedule, and compare the results with **Certificates** on the tunnel's page.